An observability engineer named Wen notices gaps in a tracing dashboard and wants a Python check that shows whether trace data is being delivered, rather than inferring it from empty charts.

The telemetry destinations resource in the Anthropic Python SDK carries delivery information in `delivery_health`. Version 2.20.0 (2026-12-10) added `delivery_health.traces` to beta telemetry destinations, so Wen's check needs at least that version to find the field in the SDK.

A later release matters for the same script. Version 2.22.0 (2026-12-16) removed deprecated fields from beta telemetry destinations and directed callers to read `last_error`, `last_error_at` and `last_success_at` under `delivery_health.traces` instead of directly under `delivery_health`. Wen writes the check against the nested location. Version 2.22.0 also added support for telemetry destinations outside beta.